Building and updating coverage models, separating signal from noise and pressure-testing their own work are three things that analysts at one Anthropic customer do with the same tool. The customer said all of it comes with a step-change in efficiency for investment professionals who live in data and analytical models. Its statement on the Claude for financial services page names the tool as Claude for Excel.